The "Published" toggle in standalone Claude Design (claude.ai/design) makes a design system available to the team. Turn it on once you're happy with the design system that Claude generated from your brand assets. After publishing, projects created from the Claude Design home screen in your organization use that design system instead of the default.